**`target`, `audience` and `token_expires_at` on the token mint activity**

On the Compliance API activity `ccr_agent_proxy_anthropic_oidc_token_minted`, recorded when the Claude Code agent proxy mints a short-lived identity token, `target` is the credential's configured target, e.g. "aws", "gcp" or "direct". The meaning of `audience` follows from it:

- "aws": the fixed token-exchange audience.
- "gcp": the credential row's Google workload identity pool provider URL.
- "direct": the audience configured on the row.

`token_expires_at` is an optional date-time that says when the minted token expires.